**Some of our deny rules show up as `Read([REDACTED])` in Claude Code telemetry and others as plain `"[REDACTED]"`. Why the difference?**

It depends on the tool the rule names. With `OTEL_LOG_MANAGED_SETTINGS=1`, the `claude_code.managed_settings_resolved` event (v2.1.274 or later) exports a redacted `managed_settings.settings` attribute. A rule in `permissions.allow`, `permissions.deny` or `permissions.ask` keeps its tool name and loses its content when the tool is built into the Claude Code version sending the event, or when it is an `mcp__` reference like `mcp__jira__create_issue`. That produces output such as `Read([REDACTED])`.

Every rule outside those two cases is exported whole as `"[REDACTED]"`, with no tool name shown.